Lena's study-hall web app sometimes has three students on camera and sometimes a dozen, and she wants a simple rule for how sharp each tile should be. The React `VideoGrid` example in the video-rendering guide of the Zoom plugin for Claude, written for the Zoom Video SDK for Web, uses one threshold. Its `participants` list holds only people with video on. With four or fewer of them, tiles render at `VideoQuality.Video_360P`; with more than four, they render at `VideoQuality.Video_180P`.

```typescript
const quality = participants.length <= 4 
  ? VideoQuality.Video_360P 
  : VideoQuality.Video_180P;
```

The grid passes that `quality` value to every `VideoTile`, the component that shows one person. The guide labels 360P as standard and 180P as low quality.